A special education co-teacher keeps adding hints to a civics worksheet for students working below grade level, until she suspects the page now does the reasoning for them. She needs a way to tell help from takeover. Rule R4, on below-level scaffolds, in the social studies reference of Anthropic's `k12-lesson-differentiation` skill addresses exactly this. Its goal is "to preserve productive struggle, not eliminate it." Scaffolds should support thinking without revealing answers or collapsing the historical or civic reasoning that the standard requires. The rule supplies a test she can apply to each hint: does it leave the disciplinary thinking to the student, or does it perform that thinking for the student? A support that performs the thinking is not a scaffold under R4.